**When the Documentation Disagrees with Itself: Zoom's React Native Meeting SDK Wrapper**

The GitHub repository anthropics/knowledge-work-plugins contains a partner-built Zoom plugin, a Claude plugin for planning, building and debugging Zoom integrations. Within its Meeting SDK skill, the React Native troubleshooting material includes a file titled "Deprecated and Contradictions Notes." That file records inconsistencies observed from analyzed package and source artifacts of Zoom's React Native Meeting SDK wrapper, the package through which a React Native app uses the Meeting SDK. Three of its six entries concern documentation rather than code.

The first is a mismatch in reference URLs. For the full API list, the package README sends readers to `react-native/annotated.html`, but the current typed reference entrypoint is `modules.html`. The notes classify this as a documentation routing inconsistency across versions.

A second entry concerns which SDK the wrapper rests on. Crawled React Native docs contain wording that the Meeting SDK wrapper is based on the native Video SDK version. The notes regard this as a likely wording issue in the docs, and they advise aligning an implementation to the Meeting SDK package/version compatibility docs.

The third is a version and toolchain caveat. The demo notes contain setup steps that depend on the version in use, with artifact handling for versions before `6.4.5` given as an example, and they also state a non-Expo limitation. To avoid false assumptions during upgrades, the Zoom plugin's notes recommend keeping integration guides version-scoped, meaning tied to the version they describe.